Sakura writes firmware with her editor on one monitor and a standalone terminal app on the other. She starts Claude Code in the terminal app and has a shell alias that adds `--ide` every time, so that it links to the open editor.

Claude Code's `autoConnectIde` key makes the alias unnecessary. It is a Boolean global config setting, and when it is `true`, Claude Code connects to a running IDE automatically on being started from an external terminal. The key goes in `~/.claude.json` and is ignored in `settings.json`:

```json
{
  "autoConnectIde": true
}
```

The default is `false`, which only stops the automatic connection from external terminals. Even then, Claude Code still connects when it is run inside a VS Code or JetBrains terminal, or when started with `--ide`, which is why Sakura's alias worked.